A 400 error on a Claude Opus 5.5 request that forces a tool call points to the `tool_choice` setting. Like Claude Fable 5.1, Claude Opus 5.5 rejects the types `any` and `tool`. The recommended replacement has two parts: strict tool use, which guarantees schema-conformant tool inputs, and the `tool_choice` type `auto`.